Claude for Financial Services Skills, a research preview open to Claude for Financial Services users who sign up on the waitlist and receive access, support workflows such as valuation modeling, research reports and due diligence. Providing context is one of the best practices for working with them. In the prompt, the user shares relevant details about the task, such as the industry the company operates in, the time period under review, or the specific metrics the analysis should focus on. For the Earnings Analysis Skill, that could mean naming the quarter and the key metrics of interest.